**How long has Claude had a file editing tool?**

*Curious: when did Anthropic first ship the text editor tool, for what model, and what could it do at launch?*

The initial release came on October 22, 2024. It carried the version identifier `text_editor_20241022` and launched with Claude Sonnet 3.5, a model that has since been retired. At launch, the tool let Claude view, create and edit files through five commands: `view`, `create`, `str_replace`, `insert` and `undo_edit`. Four of those carried into later versions, while `undo_edit` was removed in `text_editor_20250429`, the version for Claude 4 released on April 29, 2025. A further update, `text_editor_20250728`, followed on July 28, 2025.